**Q: I'm signed in to the Claude app, so I assumed a `claude` command launched from a session there would share that sign-in. Instead I get `Programs started in a Claude app session can't use the app's sign-in`. What's the fix?**

As the message says, the app's sign-in isn't available to programs started in a Claude app session. Open a terminal on the machine where the `claude` command ran and log in to Claude Code there:

```
claude auth login
```

The machine matters. If the `claude` command ran on a different computer from the one in front of you, use a terminal on that computer.